What got logged in a team's CRM (customer relationship management) system and what actually happened on a deal are treated as different things in one Claude marketplace listing. That listing says its answers are based on what actually happened, and not only on the logged CRM entries. The claim belongs to the listing for Backstory, the plugin that connects Claude to deal and account history covering emails, meetings, calls, and CRM records.